Tomasz maintains a recipe app and removes uploaded files through the Claude API. He is defining the data type that parses the reply to a removal and needs to know which fields to expect and which might be missing.

The reply comes from Delete File (`DELETE /v1/files/{file_id}`), part of the Files API in the beta reference, and it is a `BetaDeletedFile` object. That object has two fields. The first, `id`, is a string giving the ID of the file that was deleted. The second, `type`, names the kind of deleted object. It is optional, its default is `file_deleted`, and for a file deletion its value is always `"file_deleted"`.

So Tomasz declares `id` as a string and marks `type` as optional, falling back to `"file_deleted"` when it is absent. He uses `id` to find the matching row in his own database.